**Update Bundle Plugins as a way to re-add a removed plugin**

Update Bundle Plugins can bring a removed plugin back to a Bundle under two requirements: the organization has no restriction on changes, and the plugin still passes the conditions for adding plugins. Passing may mean clearing its `not_available` settings or group settings, and doing so can make the plugin available to more members. Record the settings before you touch them, and reinstate them once every Bundle has the plugin again. The request is part of the Claude Tag API, in beta for Claude Enterprise organizations only.